**A stopped reply that never reaches the error handler**

A Java backend for a science homework helper wraps its Claude API calls in error handling. Now and then a Claude Opus 5.6 answer is stopped, yet nothing appears in the error log.

Nothing appears because a stop by a safety classifier isn't delivered as an error. The API returns a normal response whose `stop_reason` is `"refusal"`, so the backend needs to inspect that value on successful responses.

To see which area was involved, read the category field. Its spelling depends on the SDK language:

| Where | Field |
| --- | --- |
| API response | `stop_details.category` |
| Java, PHP | `stopDetails.category` |
| C#, Go | `StopDetails.Category` |

The field names a category only if the refusal has one. The Java code should therefore read `stopDetails.category` and also cope with a refusal that carries no category.